`/commercial-legal:review`, a skill in Anthropic's Commercial Counsel plugin, is intended for requests such as "review this contract", "check this MSA", "is this NDA okay" or "look at this SaaS agreement", and for cases where the user attaches an inbound agreement. The agreement can arrive as a file path, a Drive link, a CLM (contract lifecycle management) ID or pasted text. If the user supplies none of these, the skill tells Claude to ask for one.

```
/commercial-legal:review vendor-msa.pdf
```